**Q: People at my new job say "the commitment" whenever Claude API Priority Tier comes up. What did the company actually sign up for?**

A commitment is the capacity agreement that gives an organization access to Priority Tier, the service tier whose requests the API prioritizes over all others. It pins down four things:

1. How many input tokens per minute are committed
2. How many output tokens per minute are committed
3. How long it lasts (1, 3, 6, or 12 months)
4. Which specific model version it's for

Input and output are separate amounts, and a request's assignment to Priority Tier is checked against them. Service tiers are legacy, so new commitments can't be purchased, but your company can keep using its existing one through the contract end date.